**`mcp_servers` accepts both server kinds**

The `mcp_servers` option of `ClaudeAgentOptions` in the Claude Agent SDK for Python is a dict of named MCP servers, and one dict can mix two kinds. An in-process SDK MCP server, created with `create_sdk_mcp_server`, appears as its server object. An external server that runs as a subprocess appears as a stdio dict. Below, `sdk_server` is an SDK server built earlier.

```python
options = ClaudeAgentOptions(
    mcp_servers={
        "internal": sdk_server,      # In-process SDK server
        "external": {                # External subprocess server
            "type": "stdio",
            "command": "external-server"
        }
    }
)
```